**Worked Example: Staffing a Claude Cowork Pilot**

An IT lead at a company on Claude Enterprise is preparing to deploy Claude Cowork, the Claude product to which users delegate multi-step knowledge work. The pilot covers three departments: finance, marketing, and operations. The company uses Slack and Google Workspace, and its staff run macOS and Windows, with a few Ubuntu machines.

**The app.** Pilot users will have Claude work on local files. The Claude Desktop app is required for that, as it is for work on desktop applications or the browser. All three operating systems are supported, although Linux support (Debian and Ubuntu) is in beta. The lead can push the app through mobile device management (MDM) or let users self-install. She chooses the MDM push and plans communications so that users know to install the app before launch day.

**The technical team.** She confirms who holds the Primary Owner role, of which an organization has one. The DNS admin and identity provider (IdP) admin items are already done because the company is on Claude Enterprise. Connector owners are assigned one per data source, so she needs two. A company that also used M365 would add a third. Deploying centrally adds an MDM admin. She contacts everyone now, since later steps stall when these people are not looped in early.

**The champions.** The guideline is 2–3 internal champions per department, drawn into the pilot group. Three departments call for six to nine people, who will drive peer adoption after the technical setup.